**Questions and answers: confirming that a Google Workspace email mismatch in Claude is resolved**

*Who needs these checks?*
Admins of Claude Enterprise plans and Console organizations using SCIM provisioning, after fixing a case where SCIM (seat provisioning) and SAML single sign-on (SSO) sent different emails from Google Workspace. Team plans don't offer SCIM provisioning, so they are outside this scenario.

*What should the admin look at first?*
The provisioning log. For a sample of provisioned people, the logged email should have the same format that SSO sends.

*How does an affected person test the fix?*
They clear browser cookies for claude.ai and log in via SSO. Success means landing directly in the organization's workspace without any error.

*What if Claude Code was failing?*
The person runs the login command again and confirms that the email matches their provisioned seat.

```bash
claude auth login --sso
```

Members of a Console organization use this form:

```bash
claude auth login --console --sso
```

*SCIM shows the new email, so why does login still fail?*
Check for rogue free organizations or ghost accounts, which are leftover seats provisioned under the wrong email. Then clear browser cookies and retry.

*How are accidental free accounts prevented?*
Turn on "Restrict organization creation" in the organization's Identity and access settings. People who aren't yet provisioned then see a clear error rather than landing on a free personal account.

*What about free accounts that were created earlier?*
Free personal Claude accounts that people created before the restriction was in place are removed by contacting Claude's Support team.